Split-pane agent teammates in Claude Code were changed in version 2.1.323 (November 12, 2026) to check that requests come from their team lead. The release named two consequences. A teammate that outlives its lead has its asks refused, and plan approvals must be re-sent after `/clear` or `/resume`.